**The `--environment` flag and non-GitHub hosts**

Starting a Claude Code cloud session with the `--environment` flag has its own set of requirements. Those requirements are the ones to check when the session runs in a self-hosted environment and the repository lives on a git host other than GitHub. A self-hosted environment is an organization's alternative to the default, Anthropic-managed infrastructure, and cloud sessions run there when routed to it.